**Troubleshooting: your model is missing from the browser use list on Microsoft Foundry (hosted on Azure) or Claude Platform on AWS**

*Situation.* A browser agent declares `browser_toolset_20260801`, the toolset that lets Claude operate webpages in a browser your application runs. You plan to move the agent to another platform and find that its model isn't listed there for browser use.

*Cause.* Browser use support is listed per platform, so a model that has the tool in one place may lack it in another.

*If the target is Microsoft Foundry (hosted on Azure).* Seven models have the tool there through the Messages API: Claude Opus 5.5, Claude Opus 5, Claude Opus 4.8, Claude Sonnet 5.6, Claude Sonnet 5.5, Claude Sonnet 5 and Claude Haiku 5.5. Three gaps follow from that list. It has no Claude Fable model, it has no Claude Mythos model, and it omits Claude Opus 5.6. Watch the version numbers, because Claude Sonnet 5.6 is present while Claude Opus 5.6 is absent. An agent built on Claude Opus 5.6 needs one of the seven listed models, such as Claude Opus 5.5, to use the tool on this platform.

*If the target is Claude Platform on AWS.* The Messages API there supports browser use with Claude Fable 5.2, Claude Fable 5.1, Claude Fable 5, Claude Opus 5.6, Claude Opus 5.5, Claude Opus 5, Claude Opus 4.8, Claude Sonnet 5.6, Claude Sonnet 5.5, Claude Sonnet 5 and Claude Haiku 5.5. The Mythos family is missing entirely, so a Mythos-based agent must change model or platform.

*Comparing the two.* Claude Platform on AWS covers all seven Azure-hosted Foundry models and adds four: the three Fable versions and Claude Opus 5.6.